It is late on a Friday, and Devraj, a site reliability engineer, is asked why an agent run seems stuck. He did not write the application and has no wish to set up its codebase. He has a terminal, an API key and the identifier of the Claude Managed Agents session.

One curl command against List Events, a beta endpoint on the Claude API, shows the session's events, meaning its recorded messages, tool calls, errors and status changes:

```bash
curl https://api.anthropic.com/v1/sessions/$SESSION_ID/events \
    -H 'anthropic-version: 2026-10-21' \
    -H 'anthropic-beta: managed-agents-2026-04-01' \
    -H "Authorization: Bearer $ANTHROPIC_API_KEY"
```

He sets `SESSION_ID` and `ANTHROPIC_API_KEY` in his shell first. The call is a GET request with three headers: the API version, the Managed Agents beta name, and the key as a bearer token. The reply is JSON with the events in a `data` array.